A front-end developer sends her Claude Code requests to a custom API address and likes having Claude work with her browser. After an update, the browser feature starts obeying rules her organization set, although she changed nothing locally.

The feature is Claude in Chrome, and the custom address is the `ANTHROPIC_BASE_URL` variable. Claude Code 2.1.359 (January 5, 2027) changed Claude in Chrome to follow the organization's Claude in Chrome policy when `ANTHROPIC_BASE_URL` is set. Having that variable set does not place her outside the policy.

Her next step is to find out what her organization's Claude in Chrome policy says, since that is what Claude in Chrome follows in her setup. Administrators can read the change the same way: from 2.1.359, their policy reached users who have `ANTHROPIC_BASE_URL` set. The command `claude --version` shows which version is installed.